To keep typos out of a deployment file, an engineer at a photo-printing service wrote a check that rejects any Claude model name ending in a long run of digits. The file lists the models allowed to return order complaints as labeled JSON.

That check blocks valid entries. The JSON labeling relies on structured outputs on Claude Platform, where Claude's response follows a JSON schema sent with the request, and two of the supported models have dated IDs: `claude-haiku-4-5-20251001` and `claude-opus-4-5-20251101`. The eight digits at the end are part of each ID as listed, so the file should carry them exactly in that form. The remaining supported IDs, such as `claude-haiku-5-5`, `claude-sonnet-4-6` and `claude-opus-5-6`, have no date suffix, so the engineer's rule has to accept both styles.